**Say I spot a wrong datum during the rfq-to-quote review and fix it. Where does that fix get written down?**

Your correction goes into `approval.note`. In Claude for Manufacturing's rfq-to-quote skill, the design step (step 7) always emits its geometry estimate, the per-line result of building the internal estimating model, as `draft`. Gate 3 is the checkpoint where the estimator confirms or corrects that draft. When you correct something there, Claude records the correction in `approval.note` and re-emits the geometry estimate as `confirmed`, stating who confirmed it and when. Hours for the line are then derived from what you confirmed.